**Before I turn this on: /oc-status only writes drafts and never emails our outside firms on its own, yes?**

Correct. Sending the emails is listed explicitly among the things the `/oc-status` skill does not do. The skill, part of the litigation-legal plugin in Anthropic's claude-for-legal repository, produces drafts of weekly status requests to outside counsel, as markdown files and, when the Gmail MCP is authenticated, as unsent Gmail drafts. Counsel reviews each draft and does the sending. Even with Gmail connected, a message reaches the outside firm only when you send it.